An OAuth client-credentials grant run inside a Claude Managed Agents sandbox leaves a readable token there, even when the secret used for the grant is a vaulted `environment_variable` credential. Substitution replaces the placeholder on outbound requests only, so the session token that comes back arrives in the sandbox unredacted. Any client that trades a vaulted secret for a session token has the same problem. Perform the exchange yourself, then store the resulting token in the vault instead.